# Lab exercise: from first upload to a pinned plugin

**Aim.** Complete the one-time setup for a release pipeline on the Plugins API. You need a Claude Enterprise organization and a plugin build you are willing to pin permanently.

**Overview.** Setup has four steps: locate the marketplace, create the plugin, check the scan, and pin. Steps for each new build come afterward. This lab uses a new plugin, so it runs all four. With an existing plugin in a `manual` marketplace, pinned or not, you would pick the version to serve, note its ID, and skip to task 3.

**Task 1.** Identify the `manual` marketplace that will hold the plugin.

**Task 2.** Upload your first build with `POST /v1/organizations/plugins`. Write down `latest_version_id` from the response.
*Check:* which version is served now? The build you just uploaded is, and the ID you wrote down is the version your pipeline wants served.

**Task 3.** Read `GET /v1/organizations/plugins/{plugin_id}/versions/{version}`. If `content_scan` is not `null`, repeat the read at 30-second intervals until `content_scan.status` stops reading `processing`. Continue only on `null`, or on `completed` with `pass` or `warn`.
*Check:* when do you give up? The API never times the scan out for you. Most scans take about 1–2 minutes, so choose your own limit, for example 15 minutes. Later builds use this same check.

**Task 4.** Send `POST /v1/organizations/plugins/{plugin_id}` with this body:

```json
{"served_version_id": "<the ID from task 2>"}
```

*Check:* why send it when that version is already served? The request creates the pin. On an already pinned plugin it would set the pin through the API, however the pin was set before.

**Follow-up.** Upload a second build. It is stored and members stay on the first. The pin cannot be removed, so this build and every later one is served only after promotion.